**Progress updates on Claude Platform**

Progress updates are a Claude Platform feature related to thinking. They are delivered as blocks in a Claude API response, and those blocks can be streamed. Whether they are written at all depends on the model. Before an application relies on progress updates, its developer should confirm that the chosen Claude model is one that writes them.